Up to $45,000 is the value that Anthropic puts on a set of discounts and credits offered by companies building with Claude. Anthropic frames them as tools for running an AI-native company. Access to the discounts and credits comes with membership in Anthropic's program for early-stage founders, which is named Claude Startups.